**Briefing for reviewers: reading a binder-gauntlet dossier**

A dossier written under the binder-gauntlet skill (anthropics/life-sciences repository) reports computational checks on de novo designed protein binders. A reviewer should expect nine topics. The first is binding evidence beyond the objective, with controls and a consensus call. The next four are function/blocker, specificity and species cross-reactivity, robustness, and native context. Sixth comes developability per design, and seventh the interface metrics, marked uncalibrated. The last two record omissions: candidates set aside and why, and what was not checked and why.

The skill's limits language governs how these topics should be read.

In topic 1, agreement among several co-folding models (predictors that fold binder and target together) counts as correlated evidence, because such models share training data. The controls reported there show that the pipeline is not trivially fooled. They do not show that the designs bind. Confidence scores need similar care: according to the skill, filtering on confidence raises hit rates in the lab but does not predict affinity.

In topic 6, developability descriptors appear against references. They are not presented as pass/fail verdicts.

One more statement is worth looking for. If the skill was discovered only at the end of the design campaign, its instruction is to run the checks in the listed order on the final set and to declare in the dossier that it was applied post hoc.